Someone stops a self-hosted Claude Managed Agents server while risk detection is partway through a check, and that check fails. A shutdown is only one of the ways a check can fail, and the initial response is to try again, either with the **Run check** button or by letting the next check come around. This applies when the page says "Failed" or "Last check didn't finish".